Is the ID wrong, or is the whole feature out of reach? A developer at a ski resort group faces that question when her attempt to label a months-old Claude project with its mountain returns `404`.

One extra call separates the two cases for project tags, a beta feature of the Admin API. She lists the organization's tag keys (the names that tags can use), keeping the same Admin API key and the same headers as the failed request. A `404` on that call means that the endpoints aren't available to the request, and the causes to check are a missing beta header, a key for a parent organization, or an organization without access. When only the request for one project or one tag key returns `404`, the API can't find that item, so she checks the ID she sent.